**Q: What should happen, in order, when someone clicks Join in a React app using Zoom Component View?**

The React pattern in the partner-built Zoom plugin's Component View skill (anthropics/knowledge-work-plugins) puts the steps in a `useCallback` function. It returns early if either ref, the client or the container div, is empty. Next it fetches `signature` and `sdkKey` from the backend, awaits `init()`, and then awaits `join()`. Success sets the `isJoined` state, and a caught error goes into an error state.

```tsx
const joinMeeting = useCallback(async () => {
  if (!clientRef.current || !containerRef.current) return;

  try {
    const { signature, sdkKey } = await fetchSignature(meetingNumber);

    await clientRef.current.init({
      zoomAppRoot: containerRef.current,
      language: 'en-US',
      patchJsMedia: true,
      leaveOnPageUnload: true,
    });

    await clientRef.current.join({
      signature,
      sdkKey,
      meetingNumber,
      password,
      userName,
    });

    setIsJoined(true);
  } catch (err) {
    setError(err instanceof Error ? err.message : 'Failed to join');
  }
}, [meetingNumber, password, userName]);
```